Helen administers tooling for a twelve-person agency. A contractor has asked her what must be in place before his script can start Claude Code sessions over HTTP, and she wants to check the account side before he writes any code.

The script would call the Claude Code routine fire endpoint, an experimental API that starts a new run of a routine (a saved prompt, repositories, and connectors). Helen has these things to confirm. The claude.ai account must be on a Pro, Max, Ultra, Team, or Enterprise plan, and it must have Claude Code on the web enabled. A routine must also exist already, created at claude.ai/code/routines, since the endpoint runs existing routines. With the routine in place, the contractor also needs a bearer token generated for that specific routine in the Claude Code web UI.